Setup for client-side fallback, the Claude SDK feature that retries refusals on other models, has two steps. First, the middleware is attached to the client together with the fallback models. Second, requests are sent through a beta Messages method, because the middleware is in beta and those are the calls it handles. In Python:

```python
from anthropic import Anthropic, BetaRefusalFallbackMiddleware

client = Anthropic(
    middleware=[BetaRefusalFallbackMiddleware([{"model": "claude-opus-4-8"}])],
)
response = client.beta.messages.create(
    model="claude-opus-5-5",
    max_tokens=1024,
    messages=[{"role": "user", "content": "How do I prevent buffer overflows in C?"}],
)
```